A `schema_enforcement_failed` turn, which models later than Claude 5.5 can return when output doesn't match your schema, normally has its tool calls skipped by the Claude SDK tool runner (beta). Four exceptions exist. SDK versions released before August 26, 2026, can run the calls, even an unfinished one, so use the latest version. In Python and TypeScript, `generate_tool_call_response()` (`generateToolResponse()` in TypeScript) runs them. TypeScript and PHP run them when `pushMessages()` or `setMessagesParams()` adds the turn as the last message. Finally, `run_tools_eagerly` in Python or `runToolsEagerly` in TypeScript can run a complete call before the turn stops.